**Q: When I use "Add from Google Drive" in Claude, is Claude calling a tool to go pick my documents? I'm trying to map it to MCP concepts.**

The concept it maps to is resources, not tools. In MCP (Model Context Protocol), a resource is data whose fetching and use are controlled by the application code, and "Add from Google Drive" in Claude's interface illustrates that pattern. The application code determines which documents to show you, and the application code also handles injecting their content into the chat context. A tool would be a function that Claude decides to call by itself, as when it executes code. With the Google Drive feature, the app is the part of the stack doing the work of listing documents and adding their content.